Managing every coding agent from a central control plane, whether it runs locally or in the cloud, is one of the things developers use Warp for. The ways to launch an agent are a CLI, an API or an SDK, which makes it possible from any surface. Claude Code and Warp Agent are examples of the agents that run in Warp's agentic development environment.